After hearing that a colleague had become a "member" of a Model Context Protocol (MCP) working group, Tomasz updated the team wiki to say she now held membership across the whole MCP project. She corrected him.

WG Member is a group-level tier, separate from the project-wide Member role. A person may be a WG Member without holding Member status, and a project Member may hold no WG Member tier. Tomasz should record her as a WG Member of that particular group.

The tier is also not universal. MCP interest groups, which identify and discuss problems, primarily operate with Observers, Participants and Facilitators. An interest group may adopt the WG Member tier if its work warrants formal decision-making, so Tomasz should not assume that every interest group has WG Members.